**Reference card: bucket versus key in AWS CloudTrail for Enterprise Frontier Safeguards**

Enterprise Frontier Safeguards (EFS) is a beta feature of Claude Platform. An organization that keeps its EFS bucket on Amazon S3 and audits its customer-managed key in AWS CloudTrail will meet two Anthropic AWS accounts, one per resource.

| | Amazon S3 bucket | Customer-managed key |
| --- | --- | --- |
| What to inspect | `AssumeRole` calls into the IAM roles that setup created | Calls to the key from outside your team |
| Anthropic account | The one your setup file named; Claude Console setup files name `804820989669` | `userIdentity.accountId` is `915198916910` |
| Further mark | Compare with your setup file | `userIdentity.principalId` ends in `:anthropic-cmek` |

**Notes on the bucket column**

- Read **Event history** in `us-east-2`. A bucket located in another region doesn't change this.
- The rule applies to all such calls: each `AssumeRole` call into those roles should originate from the account in the setup file.
- These events identify who assumes the roles. Logging of object reads, writes, and deletes is a separate addition that you configure if you want it.

**Notes on the key column**

- Expect both values together, the account `915198916910` and the `:anthropic-cmek` suffix.

**Keeping the numbers straight**

Pair each number with its resource when you build a saved search or an allowlist. Account `804820989669` belongs with role assumption for storage, and account `915198916910` belongs with key use. A filter that swaps them would mark Anthropic's normal calls as unknown. If a caller fits neither your team nor the expected Anthropic identity, contact your Anthropic account team.